`messages.create` in the Anthropic Ruby SDK accepts `cache_control:` as an argument of its own, at the same level as `model:` and `messages:`. Passed there, the prompt cache marker is auto-placed on the last cacheable block of the request, so the developer does not pick a block. The alternative is to write `cache_control` inside a block's hash, such as the last block of the `system_:` array.

```ruby
message = client.messages.create(
  model: :"claude-opus-5-6",
  max_tokens: 16000,
  cache_control: { type: "ephemeral" },
  system_: [{ type: "text", text: long_system_prompt }],
  messages: [{ role: "user", content: "Summarize the key points" }]
)
```